**Troubleshooting: leftovers after tearing down a compromised MCP tunnel on Kubernetes**

These entries apply to Claude Enterprise MCP tunnel stacks deployed with Helm, Argo CD, or `kubectl apply`, during the cleanup that follows archiving a compromised tunnel. The commands assume the install name `mcp-tunnel`.

**How do I know whether anything is left?** Delete the credential Secrets, then list pods and Secrets. Extend the delete command to cover every token, certificate authority (CA), and certificate Secret that you found in the namespace.

```bash
kubectl -n mcp-tunnel delete secret mcp-tunnel tunnel-connect
kubectl -n mcp-tunnel get pods,secrets
```

Certificate renewal pods that stay on Argo CD are acceptable. Nothing else from the install should appear.

**The list shows `mcp-tunnel-setup` pods.** These come from a setup Job that failed. Remove the Job along with its objects:

```bash
kubectl delete job,sa,role,rolebinding,netpol -n mcp-tunnel \
  --field-selector metadata.name=mcp-tunnel-setup
```

**An object survives deletion on Argo CD.** Remove the `argocd.argoproj.io/hook-finalizer` finalizer from it. One way is to open the object with `kubectl edit`.

**The Deployment came back on Argo CD.** Automated sync restores it. Sync is meant to be turned off before the stack is stopped, and an Application that you will not reuse should be deleted before you delete the credentials.

**The install was made with `kubectl apply`.** There is no Helm release to uninstall. Before deleting the credentials, delete from the cluster the resources defined in this install's manifests.